**Q: The `sk-ant-admin` key that handles our invites and workspaces is already in the deploy environment. Reuse it to create end-customer profiles on the Claude API?**

That key won't do. User profiles, which attribute requests to your end customers, are a separate API from the Admin API under `/v1/organizations/*`, and the `/v1/user_profiles` endpoints don't take an Admin API key. They accept either of two credentials: a Developer API key, or a token with the `workspace:developer` scope. Whichever you choose must come from a person or a service account that has the developer role or a higher one. Keep the admin key for organization management, and give the component that registers customers its own credential of one of those two kinds.